Mei, a graduate student new to protein design, suspects that her scoring setup is too generous. She wants to feed it two things that should fail: a scrambled sequence, and a perfectly good protein that has nothing to do with her target.

Both appear as negative controls in the PD-L1 reference panel of the binder-gauntlet skill (GitHub repository anthropics/life-sciences). The "no fold" negative is shuffled PD-1: it keeps the same composition as PD-1, the receptor that naturally engages PD-L1, with the sequence reordered. It is made in-session from the PD-1 chain of PDB 4ZQK. The "folded, unrelated" negative is barstar, cut from a barstar chain of PDB 1BRS, the barnase–barstar complex, which the sample's script saves as `controls/1BRS.cif`. The gauntlet runs both through the same screen as the designs, which lets Mei see how her setup scores them.